A developer named Kenji built a small dashboard in Claude Code that connects to another website. He wants to invite a collaborator to it by email, as he did with last week's mockup, but the Share menu says this one can't be shared that way.

Email invitations, in beta on Claude Pro, Max, Ultra, Team, and Enterprise plans, don't cover every Claude artifact. Two kinds are excluded:

- Artifacts that connect to other websites
- Artifacts with an uploaded file that's still being checked or didn't pass the check

Kenji's dashboard falls in the first group. The same block would appear on an artifact with no website connection if one of its uploaded files were still being checked or had failed. In either case, the "Share" menu tells him when the restriction applies.